Whether the user is asserting or defending alters the analysis: in a civil element chart the burden flips, and in a patent chart the framing flips between infringement and invalidity. The stage of the case has a smaller effect, because across pre-filing, pleadings, discovery, MSJ (motion for summary judgment), trial prep and post-trial only the output's framing differs, not the chart. Side and phase, with jurisdiction or forum and an existing chart for `--review`, make up the intake shared by both modes of `/claim-chart` in Anthropic's claude-for-legal repository.